**"Local network access" in the Claude Desktop built-in browser**

"Local network access" is a per-site setting that Claude Desktop v4.4212.0 (2026-10-29) added to the menu of its built-in browser. The release also made the browser ask a question the first time a site tries to use that access. The setting was intended for two kinds of site: sign-in pages that check a desktop agent such as Okta Verify, and sites that talk to devices on the user's network.